**Q: I heard Claude merged chat and Cowork into one thing for everybody. Why does my work account still show them separately?**

The merge hasn't reached everybody. The new Claude experience, which combines chat and Claude Cowork, is rolling out to Pro, Max, and Ultra plans. For Team and Enterprise plans it depends on a setting: the combined experience is available in organizations where **Chat and Cowork unified** is turned on. An organization that hasn't turned it on keeps chat and Cowork as separate options. If your work account belongs to a Team or Enterprise organization and still shows two options, ask an owner whether **Chat and Cowork unified** is on.